**Is the compaction beta header needed only once?**

*I've used plenty of beta flags. For on-demand compaction on the Claude API, I assume I set the header on the summarize call and drop it afterward, since the follow-up turns are ordinary messages. Right?*

No, the header stays. On-demand compaction is in beta and uses the header `compact-2026-09-04` in two places. The first is the request that asks Claude for the summary. The second is each later request whose `messages` include the signed `compaction` block, which is the summary plus signature that the first call returned. Those follow-up turns still carry the block, so they still need the header. In the Python SDK, pass `betas=["compact-2026-09-04"]` to `client.beta.messages.create` for both kinds of request.